Four name prefixes organize a set of 24 tools that Claude gets for working with IDC research. One example from each prefix:

```
document-download_search_download_document
qda_qda_execute_query
search_search_documents
techleader_list_vendors
```

The prefixes are `document-download`, `qda`, `search` and `techleader`, each appearing at the start of a tool's name. All 24 tools belong to IDC Quanta, a connector listed in the Claude marketplace on claude.com that links Claude to IDC's research library.